**I'm a solo developer with a Claude Console account. Reading the IP allowlist with curl returns 404. Did I miss a step?**

Likely yes: individual Claude Console accounts get 404 from the Admin API's IP allowlist endpoints (beta), so set up an organization first. A 404 has other causes too:

- The header `anthropic-beta: admin-ip-allowlist-2026-10-22` is missing.
- The access token lacks the `org:admin` scope.
- The credential doesn't match the organization type.
- The organization can't use these endpoints.

Resend with the header and a suitable credential, and contact Anthropic support if that fails. Organizations managed by a cloud platform get 403 or 404, because the endpoints aren't available there.